Mei copied her new blocking script onto a running proxy machine, sent a test request, and watched it go through untouched.

The cause lies in how Claude Code's self-hosted Agent Proxy finds its request hook, the executable named `request` that can block or answer requests. The proxy looks for the hook once, at start, so a file added afterward isn't found until the proxy starts again. It also runs a hook only when the `SELF_HOSTED_AGENT_PROXY_HOOKS_DIR` environment variable says where the hook is.

Mei sets the variable to her folder, restarts the proxy, and reads the log. A mistyped path doesn't stop startup: if the folder or the `request` file doesn't exist, the proxy starts without a hook and logs `agent_proxy_hook_missing`. That log entry tells her that her rules aren't running.